**Q: In the ping/pong part of the Zoom plugin's Linux command channel example, the pong goes back only to whoever sent the ping, right? Not the whole session?**

A: Right. In that Zoom Video SDK example, the delegate's `HandleCommand` method receives the sender and the command text. The commands are JSON-formatted strings, and the method spots a ping with a plain substring search for `"type":"ping"`. When it finds one, it replies with `SendToUser`, the targeted send on the example's `CommandHandler` class, so only the original sender is addressed. A broadcast would use `SendToAll` instead.

```cpp
void HandleCommand(IZoomVideoSDKUser* sender, const std::string& cmd) {
    // Parse JSON commands
    if (cmd.find("\"type\":\"ping\"") != std::string::npos) {
        m_cmdHandler->SendToUser(sender, "{\"type\":\"pong\"}");
    }
}
```